**Interview question: "Pause a customer's billing without dropping the customer"**

*Prompt.* Your company runs two production apps and one test app on Linked billing (Claude Platform OAuth, beta). A customer asks to stop being billed through one app. You want to keep serving them there. What do you do?

*A strong answer covers four points.*

**Reach.** The candidate picks **Unlink** under **Linked customers** on that app's **Overview** tab, which ends the connection to that app only. The **Unlink** action on the User profiles page would cut the profile's connections to all three apps, the test app among them. From a back end, revoking by `connection_id` ends a single connection, and revoking by `user_profile_id` ends all of that app's connections on the profile, even one created after the IDs were stored. Customer billing resumes only after the code of a new approval is exchanged.

**Timing.** New customer-billed requests typically stop within about 10 seconds, regardless of who unlinked. Work already in flight completes and is billed to the customer.

**Continuity.** The user profile survives and shows as **Unlinked**. Requests sent with `bill_to: "self"` still serve the customer, at your company's cost.

**Communication.** A Console unlink triggers no email from Anthropic. Unlinking from the back end, by `auth.claude.com` or by the Claude API, does email the customer's Admin and Billing members, though neither sending nor delivery is guaranteed. The candidate should tell the customer directly in either case.